`tres-rollup-review`, a skill in the TRES Finance plugin for Claude Code, describes how a rollup rule selects sub-transactions. A sub-transaction must match all of the rule's wallet (`belongsTo_In: [internal_account_id]`), asset key (`asset_In: [asset_id]`), `platform` and `balanceFactor`. Those already rolled up (`excludeRollups`) are excluded, as are derived, locked or synced ones. The rule can optionally be narrowed with `method_ids`, `min_amount`/`max_amount`, `subtx_type`, `sender_identifier`/`recipient_identifier` and `original_sender_prefix`/`original_recipient_prefix`.